A packaging designer has uploaded several revisions of a label and needs to be sure which one is going out for sign-off. He sometimes remembers only the file's name, sometimes has a version ID, and sometimes knows just the project. The Adobe Workfront plugin in the Claude marketplace lists four approval tools that concern documents:

```
approvals_find_document_version_by_name
approvals_get_document_by_version_id
approvals_get_documents_by_project
approvals_resolve_document_scope
```

Going by their names, the first three fit his three starting points: one finds a document version by name, one gets a document by version ID, and one gets the documents for a project. The fourth is named for resolving a document's scope. All four carry the `approvals_` prefix, which places them in the plugin's approvals group.